**Memo: wider polling overlap or a reconciliation pass?**

**Question.** Our Claude Enterprise integration polls the Compliance API list `GET /v1/compliance/apps/sessions/local` with `updated_at.gte`, a filter that returns local sessions (Claude conversations on users' machines) whose last inference call is at or after the given time. We want stronger assurance that our copies of transcripts are complete.

**Why gaps arise.** Two effects make the list trail reality. A new call becomes queryable only after a short processing delay. In addition, the listed `updated_at` is a lower bound: for a session still active at a page boundary, or at the upper end of a `created_at` window, it can briefly lag the true last activity.

**Not an option: zero overlap.** Suppose a run starts at 10:00 while a session's final call, made at 09:59, is still indexing. That run cannot see the call. If the next run uses `updated_at.gte` of exactly 10:00, the call is already behind the bound, and every later run misses it too. The loss is silent and permanent. The baseline is a bound set a few minutes before the previous run's start time.

**Option A: widen the overlap.** This is a one-value change, but it still depends on what the list can show at polling time.

**Option B: reconcile periodically.** Revisit an older window and retrieve its sessions and messages again. `GET /v1/compliance/apps/sessions/local/{session_id}` and its `/messages` endpoint always reflect the exact latest retained call, so this is the more thorough alternative.

**Recommendation.** Keep the few-minute overlap on every poll and add option B on its own schedule, deduplicating sessions and messages on `id`.